**Q: As I understand it, the Anthropic API passes along every piece of a tool call's JSON the instant Claude writes it, as long as streaming is on. Correct?**

Not by default. The API buffers tool-argument chunks and validates them first, one top-level key-value pair at a time. Suppose your tool expects this:

```json
{
  "abstract": "This paper presents a novel...",
  "meta": {
    "word_count": 847,
    "review": "This paper introduces QuanNet..."
  }
}
```

The API waits until the whole `abstract` value is complete, validates that pair against your tool's schema, and sends all the buffered chunks for `abstract` at once. It then repeats the process for `meta`. Immediate forwarding happens only with fine-grained tool calling, which turns this validation off.